Opening every Google service, restricted ones included, to the Claude Console app of Claude Models on Google Cloud (Anthropic managed) is a last resort. That level, **Trusted**, doesn't limit the app to the scopes it actually requests, so a Google administrator picks it only when the two alternatives are unusable. One alternative, **Limited**, allows just unrestricted services and fits organizations with no restricted Google services. The other, **Specific Google data**, allows just the scopes the administrator names. All three sit in the Google Admin console under **Access to Google data**.